Finding the rate-limit entry that covers one particular model takes a single argument in the Anthropic Terraform provider (public beta). Give either the model's full name or an alias, and the result narrows to the one entry containing it. A 404 comes back in two cases: the model is not found, or the organization has no rate limits for it. The argument is `model`, an optional string on the `anthropic_rate_limits` data source.

```hcl
variable "model_name" {
  type = string
}

data "anthropic_rate_limits" "lookup" {
  model = var.model_name
}
```